**`--plugin-dir` overriding an installed marketplace plugin in Claude Code**

An enabled `--plugin-dir`, `--plugin-url`, or `CLAUDE_CODE_PLUGIN_DIRS` plugin replaces an installed marketplace plugin with the same manifest name in a Claude Code terminal session, unless managed settings `enabledPlugins` lock that plugin's id. The replacement is silent. `claude plugin list` still shows the marketplace row as enabled, because that row reflects your settings. Only the log under `~/.claude/debug/`, written when you start with `--debug`, records it:

```
Plugin "<name>" from --plugin-dir overrides installed version
```